**Q: I'm new to this. I read a memory with Anthropic's Terraform provider and `content` came back null. I set `view = "basic"` on the `anthropic_beta_bedrock_memory` data source, so I'm guessing that's why?**

Your guess is right. The read-only `content` attribute of `anthropic_beta_bedrock_memory` is `null` when the response uses `view=basic`. The `view` argument decides whether the text is included, and "full" is the value that includes it.

When it is present, `content` is a String holding the memory's UTF-8 text. A memory is a text document inside a memory store, and its content has a maximum size of 100 kB (102,400 bytes).

```hcl
data "anthropic_beta_bedrock_memory" "notes" {
  memory_store_id = "memstore_..."
  memory_id       = "mem_..."
  view            = "full"
}
```